Bookings at a kayak rental business live in an old desktop program and a supplier's website, and both can be operated only by clicking. The owner's developer wants Claude to drive them and to remember quirks between jobs. Her team asks for a note on which pieces are beta.

On Claude Models on Google Cloud (Anthropic managed), the core tools carry no beta label: the computer use tool for the desktop program, the browser use tool for the website, and the memory tool for the quirks.

Their helpers are different. The browser and computer use SDK toolsets are in beta, and so are the memory tool helpers. The advisor tool is in beta too.

Her note can therefore list the three tools as non-beta and flag the helpers separately. Which models support each one is shown in the **Availability** section of its page.